Explicit cache breakpoints are `cache_control` fields placed directly on individual content blocks in a Claude Messages API request. They divide a prompt into separate cacheable prefix sections, which suits prompts whose sections change at different frequencies. The markers need to sit in the same locations on every call. A multi-turn conversation has a better starting point in automatic caching, where one top-level `cache_control` field lets the system manage the breakpoint for you.